Worker authentication for self-hosted environments in Claude Managed Agents relies on AWS-issued credentials on Claude Platform on AWS. A worker has two options: AWS IAM with SigV4, or an API key generated in the AWS Console. It does not use an environment key. The Claude Platform on AWS endpoint does not work with environment keys generated in the Claude Console, which marks a difference from first-party Claude Managed Agents.